Claude Platform's Features overview lists all Claude capabilities in one place for browsing. Structured outputs appear there, as do tools and context management, and those three are examples from a longer catalog. The overview is one of four resources that the Claude Platform quickstart suggests once a developer is comfortable with the basics of the Messages API. The other three are the Models overview, the Client SDKs reference and the Authentication guide.